A DevOps engineer named Tomás has a working script that registers his company's AWS KMS key with Anthropic at `api.anthropic.com`. His team has moved to Claude Platform on AWS, and he needs to know where the request goes now.

The operation is still the beta Create External Key endpoint, which creates an external key config: an organization-scoped record of a KMS key that workspaces use to encrypt their data. On Claude Platform on AWS, the POST goes to a regional hostname:

```
https://aws-external-anthropic.$AWS_REGION.api.aws/v1/organizations/external_keys
```

The path `/v1/organizations/external_keys` is unchanged, but the AWS region now sits inside the host, so Tomás sets `AWS_REGION` before the call. The same variable appears in the signing option `--aws-sigv4 "aws:amz:$AWS_REGION:aws-external-anthropic"`, because this route authenticates with AWS SigV4 signing in place of an Anthropic API key.